# Code review: an MCP server that collects contact details and an API key

**The change.** A Model Context Protocol (MCP) server, written against the 2026-07-28 specification, uses elicitation (asking the user for input through the client) to gather contact details. The author proposes adding an API key field to the same form.

**Comment 1: the contact form is fine.** Form mode can gather several structured fields in one request:

```json
{
  "method": "elicitation/create",
  "params": {
    "mode": "form",
    "message": "Please provide your contact information",
    "requestedSchema": {
      "type": "object",
      "properties": {
        "name": { "type": "string", "description": "Your full name" },
        "email": { "type": "string", "format": "email", "description": "Your email address" },
        "age": { "type": "number", "minimum": 18, "description": "Your age" }
      },
      "required": ["name", "email"]
    }
  }
}
```

Only `name` and `email` are required. An accepted result carries the values in `content`, for instance `{"name": "Monalisa Octocat", "email": "octocat@github.com", "age": 30}`.

**Comment 2: the API key cannot join that form.** Servers must not request API keys in form mode. URL mode exists for interactions that must not pass through the MCP client: it directs the user to an external URL, out of band, and is essential for auth flows, payment processing and other sensitive or secure operations. Send this separately:

```json
{
  "method": "elicitation/create",
  "params": {
    "mode": "url",
    "url": "https://mcp.example.com/ui/set_api_key",
    "message": "Please provide your API key to continue."
  }
}
```

**Comment 3: check all three parameters.** A URL mode request MUST have `mode: "url"`, a `message` and a `url` string, and that string MUST be a valid URL.

**Comment 4: expect no key in the reply.** The client result is just `{"action": "accept"}`. Changing only the URL and message would turn this request into an OAuth authorization flow or a payment flow.